Beatriz has settled most of her university press's Claude Enterprise access questions in hallway conversations. The answers are scattered across sticky notes, and she can't recall why the production team was told to wait.

A written surface-access plan fixes this. A surface is a place where members use Claude, such as Claude chat, Claude Cowork, Claude Code or Claude for Microsoft 365. For each group, the plan records which surfaces it gets on day one, which are phased in later, and why.

The plan also needs a separate list of every group getting Claude Code. That grant travels with a boundary-configuration task for the platform lead, who sets in Claude Code's managed settings which files, commands and network destinations it can reach. Beatriz writes one row per group, then copies the digital platforms team, her only Claude Code group, onto the second list.